**Beta on every platform that offers mid-task advice**

Picking a platform does not change the maturity of Claude's executor-and-advisor pairing. A developer calling the Claude API directly, one working through Claude Platform on AWS and one using Claude Models on Google Cloud (Anthropic managed) all get it with beta status. Those three make up the supported platforms of the advisor tool, the feature in which a faster model asks a more intelligent one for a plan or course correction.